**Full list of model IDs that work with Claude API OpenTelemetry export? We mix several families.**

OpenTelemetry export, in which the Claude API sends spans to your observability platform, supports models from five families:

- **Haiku:** `claude-haiku-5-5`, `claude-haiku-4-5-20251001`
- **Sonnet:** `claude-sonnet-5-6`, `claude-sonnet-5-5`, `claude-sonnet-5`, `claude-sonnet-4-6`
- **Opus:** `claude-opus-5-6`, `claude-opus-5-5`, `claude-opus-5`, `claude-opus-4-8`, `claude-opus-4-7`, `claude-opus-4-6`, `claude-opus-4-5-20251101`
- **Fable:** `claude-fable-5-2`, `claude-fable-5-1`, `claude-fable-5`
- **Mythos:** `claude-mythos-5-2`, `claude-mythos-5-1`, `claude-mythos-5`, `claude-mythos-preview`

That's 20 model IDs in total. Two of them carry a date suffix, `claude-haiku-4-5-20251001` and `claude-opus-4-5-20251101`, so compare your IDs against the exact strings. To receive the spans, add a destination, which gives the API your platform's OTLP endpoint and how to authenticate with it.